The Compliance API switch in Claude Console, available to admins of eligible standalone Claude API and Claude Platform on AWS organizations, does two things when it is turned on. It takes effect right away, and it also turns on audit logging. Anthropic's changelog states both effects in its announcement that the Compliance API became self-serve and generally available.